A factory's shift-report summarizer runs on a physical Linux server and calls Claude with its Idira identity. The developer created the in-memory token folder by hand. After a reboot, the folder was gone and no token file appeared.

On VMs and bare metal, Workload Identity Federation with Idira Secure Workload Access (SWA) runs spiffe-helper as a system service. The service executes `spiffe-helper -config helper.conf` as the same user as the workload. Its `cert_dir`, `/run/swa-agent/anthropic`, is a tmpfs directory, which keeps the JWT-SVID (the short-lived identity token) off disk.

A reboot clears tmpfs, so the service has to create `cert_dir` each time it starts. In systemd, set these two options on the spiffe-helper service:

```ini
RuntimeDirectory=swa-agent/anthropic
RuntimeDirectoryMode=0700
```

Afterward, check that the summarizer can read the `token` file in `cert_dir`.